Automatic and information-only controls in Security posture in claude.ai can add one item to a stored attestation, the record of how an organization stands on a security control. In some cases, the attestation's fields include a copy of such a control's current value. The copy is taken when the person attests, so it reflects the value at that moment. It is not present in every attestation. When present, it sits alongside fields such as the control, the attestation's value and the attesting account.